Hold traffic back from a newly created Claude workspace until you've asked your Anthropic account team, if your company's zero data retention (ZDR) terms were signed outside the portal. This comes up while building separate workspaces for your customers who are eligible for ZDR and those who aren't. The portal in question is Anthropic's Verification Portal, and the rule applies to companies whose ZDR terms weren't signed there.